At a property-management firm, office managers can issue refunds and leasing agents cannot. Carla, the administrator, hears that the protocol behind their assistant integration no longer lets tool menus depend on the connection, and she wonders whether everyone must now see the refund tool.

They need not. SEP-2567 (created 2026-03-11, status Final) removes sessions from the Model Context Protocol (MCP), leaving `tools/list` no per-session or per-connection scope to depend on, but it still allows the list to vary by the authorization presented on the request. Credentials are carried on each request, so a server returning different tool sets to different principals or scopes relies on per-request input, not connection state. The firm's server should read the credentials on every `tools/list` request and build the list from them. It must not base the list on earlier requests made over the same connection.